Imagine an agent in Claude Managed Agents whose tool list includes `mcp_toolset` entries tied to its MCP servers, and a test session that should use none of those servers. Dropping just the servers would leave the toolsets referencing them, and the API answers 400. Both sides have to go in one request: a complete `tools` list with those entries taken out, plus a cleared `mcp_servers`. The two overrides sit in `agent_with_overrides`, shown here with the Python SDK.

```python
session = client.beta.sessions.create(
    agent={
        "type": "agent_with_overrides",
        "id": agent.id,
        "mcp_servers": None,
        "tools": remaining_tools,  # mcp_toolset entries removed
    },
    environment_id=environment_id,
)
```